**Admin is about to click accept for our cloud deployment, so ZDR is live right after, correct?**

Don't count on that, and pause before the click. On any cloud platform where you use Claude, contact your Anthropic account team before you accept the terms for offering zero data retention (ZDR) to your end customers, meaning the customers of your product. The team might need to set up access.

After acceptance, the signal that ZDR is on is the account team's confirmation, so don't assume it's active until they confirm it. Scope is another reason for care: on Amazon Bedrock, Claude Models on Google Cloud (Google managed), and Microsoft Foundry, ZDR can cover the whole account, project, or subscription.